**Can I use the Claude API just as a hobbyist?**

*Q: I'm not a business, I just tinker with side projects on weekends. Am I even allowed to use the Claude API, or is it only for companies?*

A: You're allowed. Anthropic welcomes individuals and hobbyists on the Claude API, so you don't need a company behind you to build your weekend projects with it. One condition comes with that welcome: your use of the API is subject to Anthropic's Commercial Terms of Service. The word "commercial" in the name can make it sound as though those terms cover only businesses, but they apply to a hobbyist's API usage as well. Read the Commercial Terms of Service before you start building, since they govern what you do with the API.